Being signed in to the wrong organization, or lacking a role that can link accounts, can stop you from linking a cloud account in the Verification Portal for Claude Platform. Reopening the portal in the intended organization handles the first problem, and handing the job to someone with the role handles the second. When both the organization and the role are right, click **Try again**. The message that prompts these checks is “Admin access needed”.